**A spinner that never stops in a greenhouse planner**

Growers use a planting app whose agent runs on a self-hosted Claude Managed Agents server. When they request a new sowing calendar, the file arrives and the loading indicator clears. When they only ask which month suits basil, the indicator spins forever.

The app is waiting without limit for `session.files_synced`. The server sends this event when it finishes copying a turn's outputs, the files that an agent writes under `/mnt/session/outputs`. A turn that changed no outputs has no such event, so the basil question leaves nothing to wait for.

Any wait for the event needs a time limit, such as 5 minutes. A wait that ends at the limit may also mean the server is still copying, so the app checks that it has every file before deleting the session. The event is in preview, is subject to change, and requires the `self-hosted-files-2026-12-09` beta.